**One server left running blocks the schema change**

If any server from a different release still counts as running, self-hosted Claude Managed Agents refuses the database migration and the database stays as it was. This includes a server that exited uncleanly less than 20 seconds ago; waiting out those 20 seconds clears it. The log reports the situation as `servers of another release are still running`. The remedy is to redo the upgrade from its "Stop running work" step, this time making sure all servers stop.